Compaction on Claude Platform on AWS, which condenses long conversation history, is a beta for the Messages API and for Managed Agents alike. Both cover Claude Fable 5.2, 5.1 and 5, Claude Opus 5.6, 5.5, 5, 4.8, 4.7 and 4.6, Claude Sonnet 5.6, 5.5, 5 and 4.6, and Claude Haiku 5.5. Managed Agents adds Claude Haiku 4.5. Neither list contains a Claude Mythos model.